**Inner blocks and outer blocks: the two layers of a tool result**

When Claude calls a tool through the Claude API, the answer travels back in a `tool_result` block. That block is a wrapper. Inside it is the content that the tool produced, either a string or content blocks such as text. The SDK tool runner, which is in beta, normally builds the wrapper for you, and this matters when you want to add `cache_control` to enable prompt caching. The marker is particularly useful for tools with bulky output, such as document search results, that you want cached for subsequent API calls.

Some runners keep the wrapper out of reach. The Java runner does not currently support `cache_control` on the outer block. A Java tool instead builds its `BetaToolResultBlockParam.Content` with `ofBlocks()` in place of `ofString()` and sets `cacheControl` on the text block inside. Go follows the same rule: only the inner content blocks returned by the tool can carry the marker.

Other runners let the marker land on the wrapper, each by its own route. PHP provides no callback for altering the automatically generated `tool_result` block, so the developer constructs the result and hands it over with `pushMessages()`. That call flags the state as mutated, and the runner then skips its automatic append for the turn. Ruby code edits `runner.params[:messages].last`, where the runner has already placed the results.

Rust falls outside this comparison because its SDK has no tool runner. A Rust program uses the manual tool-use loop, in which the developer's own code handles tool calls, tool results and the conversation.